Priya maintains a monorepo and is tired of clicking through the same approval dialogs whenever Claude Code wants to run a tool. She wrote a shell script to screen those requests, and it exits with code 2 when it wants to refuse one. Her refusals never count.

The event she needs is Claude Code's `PermissionRequest` hook, which runs when Claude Code is about to ask for permission to use a tool and can allow or deny on the user's behalf. On this event, Claude Code doesn't read exit code 2 as a decision. Her script has to return a `decision` object, which it can send in addition to the JSON output fields available to all hooks:

```json
{
  "hookSpecificOutput": {
    "hookEventName": "PermissionRequest",
    "decision": {
      "behavior": "deny",
      "message": "Run this command from CI instead."
    }
  }
}
```

Setting `behavior` to `"allow"` grants the request instead.